Whether a person, an event or a schedule kicks off an agent in Claude Managed Agents, the resulting run has one name. It is the unit for which Anthropic provisions a sandboxed container (a `self_hosted` environment uses the developer's worker for tools instead), and it is the last step of the onboarding arc, after the task description, the agent and the environment. Each such run is a session.